Home Screen widgets made in the Claude app can ask Claude after the user allows access, and those requests are metered. According to the Claude changelog entry of December 14, 2026, asking Claude from a widget counts toward the user's usage limits. It then uses credits, but only if credits are turned on. The widgets are in beta on Pro, Max, and Ultra plans.